**Graph Explorer test for files that Claude's Microsoft 365 connector misses**

Graph Explorer can show whether the connector's `isDocument=true` filter hides a file. Sign in as a user who can open the file, consent to Files.Read.All if asked, and run this search, replacing `budget` with a word from the file that few others contain:

```
POST https://graph.microsoft.com/v1.0/search/query
{"requests":[{"entityTypes":["driveItem"],"query":{"queryString":"(budget)"},"size":100,"sortProperties":[{"name":"LastModifiedTime","isDescending":true}]}]}
```

Rerun it with `queryString` set to `"(budget) AND isDocument=true"`. A Word, Excel, PowerPoint or PDF file appearing only in the first search isn't marked as a document; open a Microsoft Support case with both searches. Absence from both means the filter isn't the cause.